`service.name` is the attribute to filter on when searching an observability platform for OpenTelemetry spans sent by the Claude API. Set the filter to `claude-platform` to find a request's spans. If you need something to search for, use playground in the Claude Console: select a workspace covered by your destination (the OTLP endpoint configured to receive spans) and send a Messages API request from there. A request from your application or a Managed Agents session in that workspace works too.